**Q: Can a Claude plugin repeat a job on a schedule? And can one step hand off to another?**

Yes to both. Skills are the knowledge and workflows inside a Claude plugin, and a recurring skill can run as a scheduled task. Your criteria are applied on each run, so you don't have to restate them.

Skills can also chain to each other, with the output of one feeding the next. A team could, for example, have one skill score an account's renewal risk and a second skill take that score as its starting material for a summary. Plugins are offered on the paid Claude plans: Pro, Max, Ultra, Team and Enterprise.